Anthropic's customer case study on Doppel profiles a small software company in North America that uses the Claude Agent SDK. It describes a self-healing phishing defense, meaning a system that learns from real-world email threats and improves its own detection. Claude's role is to diagnose detection failures, help identify the pattern behind an attack and suggest changes so that Doppel can detect similar threats in the future. The self-healing loop ran on Claude Opus before Doppel moved it to Claude Fable in November.